**When someone opens an HTML file from a remote host in Claude Desktop, does its code actually run? If so, how do I stop it?**

Usually it does, in Claude Desktop 19.56994.0 or later. In those versions most HTML files open as a preview by default, so a page's scripts run as soon as the user opens the file. To keep previews in SSH remote sessions from running the previewed file's scripts, set this key on the device, in Claude Code managed settings:

```json
{
  "disableRemotePreviewScripts": true
}
```

Take care when adding it, because new Claude Code managed settings can replace Claude Desktop's policy, including the sandbox. Follow Anthropic's procedure "Add a key to Claude Code managed settings".